Grading a DCF model can be broken into areas: Revenue Projections, Cost Structure, Discount Rate, Terminal Value and Output Quality. Each area becomes a markdown heading with bulleted criteria beneath it:

```markdown
## Discount Rate
- WACC is calculated with stated assumptions for cost of equity and cost of debt
- Beta, risk-free rate, and equity risk premium are sourced or justified
```

Claude Managed Agents (beta) requires such a document of per-criterion scoring whenever an outcome, a target result for a session, is defined. Its name is the rubric.